**Questions administrators ask when a risk detection email arrives**

These answers cover risk detection in Claude Managed Agents, which flags agents and records findings about their sessions.

*Where do I see what was flagged?*
Two routes lead to the findings. The email has a **Review flagged agent** button, and the **Risk detection** page lets you select the risk directly. The agent's findings appear grouped by session.

*What does a single finding contain?*
Expanding a finding reveals three labeled parts. **What Claude found** is the description of the act. **From the transcript** holds the evidence for it. **What to do** gives the recommended fix.

*The excerpts are short. Can I see the rest of the conversation?*
Yes. Open one of the excerpts in the finding and click **Open session**, which lets you read the whole session rather than only the quoted evidence.

*I read the session, and the flag is wrong. How do I clear it?*
A mistaken flag can be dismissed. Find the session's row, open its menu (⋯), and click **Dismiss session**.

*Can I reverse a dismissal if I change my mind?*
No. Dismissing is permanent and can't be undone. For that reason, it makes sense to compare **What Claude found** against the evidence under **From the transcript**, and to read the full session through **Open session**, before deciding that the flag is a mistake.